An application running on `claude-haiku-5-5` can ask for its conversation to be summarized at a moment of its choosing. So can one on `claude-sonnet-5-6`, `claude-sonnet-5-5`, `claude-sonnet-5` or `claude-sonnet-4-6`. Among Opus models, the same is true of `claude-opus-5-6`, `claude-opus-5-5`, `claude-opus-5`, `claude-opus-4-8`, `claude-opus-4-7` and `claude-opus-4-6`. These are the Haiku, Sonnet and Opus entries among the models that support on-demand compaction, a Claude API beta that needs the `compact-2026-09-04` header. Fable and Mythos models are supported as well.